`{"type": "disabled"}` in the `thinking` field of a Claude Messages API request means no thinking, and the object takes no other fields. Three models that think adaptively by default accept it. Claude Sonnet 5 does so without an effort limit. Claude Haiku 5.5 and Claude Opus 5 accept it only when effort is `low`, `medium` or `high`, and return a 400 error at `xhigh` or `max`. All three return a 400 error for the type `"enabled"`.

```json
{
  "model": "claude-opus-5",
  "thinking": {"type": "disabled"},
  "output_config": {"effort": "medium"}
}
```